**Keeping a teaching assistant from getting in the way**

An assistant that teaches can go wrong by talking too early, by withholding help, or by racing ahead. All three are ruled out for a learner working through a four-cycle agent decomposition: no unprompted lecture at the outset, no refused edit meant to force learning, and no completion of every cycle at once when the request covered just the first. The phrase for the middle rule is "Explain-then-do, not gate," and it appears in the CLAUDE.md that directs Claude Code in Anthropic's StockPilot workshop.